A hobbyist setting up a browser research bot wonders which callback URLs to register and which signing secret to set, since a brief takes minutes to finish.

For the Chat SDK × Claude Managed Agents quickstart in anthropics/claude-quickstarts, the answer is none. It has no Anthropic webhook, no platform webhook and no `ANTHROPIC_WEBHOOK_SIGNING_KEY`. It holds two streams open instead.

First, the `useChat` hook POSTs to `/api/chat`, and the Chat SDK web adapter keeps the response stream open until the handler returns. Second, inside that handler, the bridge to Managed Agents holds an Anthropic SSE (server-sent events) stream for the same turn. It forwards each `agent.message` with `thread.post()`, and the adapter writes each one onto the response as its own text part.

The acknowledgment renders within seconds, and the brief lands on the same response minutes later.